**`IClosedCaptionController::AssignCCPrivilege(userId, assign)`**

`AssignCCPrivilege(userId, assign)` is the method a host uses in the Zoom Meeting SDK for Windows to grant or withdraw the privilege of typing manual closed captions (CC). The boolean `assign` is true to grant the privilege and false to remove it. A `userId` of 0 refers to the current user. The Zoom plugin's example in anthropics/knowledge-work-plugins wraps the call as follows, where `g_captionController` is the `IClosedCaptionController*`.

```cpp
void assignCaptionPrivilege(unsigned int userId, bool assign) {
    if (!g_captionController) return;
    
    // Host assigns someone to type captions
    // userId = 0 means current user
    SDKError err = g_captionController->AssignCCPrivilege(userId, assign);
    if (err == SDKERR_SUCCESS) {
        std::cout << "Caption privilege " 
                  << (assign ? "assigned to" : "removed from")
                  << " user " << userId << std::endl;
    } else {
        std::cerr << "Failed to assign caption privilege: " << err << std::endl;
    }
}
```